A travel-booking site needs code that runs whenever a customer asks for an itinerary. The agent and its sandbox environment were created earlier, so only the per-request part is left.

In Claude Managed Agents, Anthropic's hosted agent service, each run is a session. Agents started by a conversation or by an Outcome kickoff follow one runtime pattern. The code loads the agent and environment IDs from config or env vars, then makes this Python SDK call:

```python
sessions.create(agent=AGENT_ID, environment_id=ENV_ID,
                async_tools={"type": "enabled"},
                resources=[...], vault_ids=[...])
```

It opens the event stream, sends the kickoff, and loops until the terminal gate: `session.status_terminated`, or `session.status_idle` with any `stop_reason` other than `requires_action`.

Printing `https://platform.claude.com/workspaces/default/agents/sessions/{session.id}` lets the developer watch the session live in Console, with `default` replaced by the workspace slug.